"Can I make our catalog the only place people get plugins from?" asks Henrik, who runs the internal Claude Code plugin marketplace at a logistics firm. He has searched `marketplace.json`, the file that lists his marketplace's plugins, for a switch that would lock engineers out of other catalogs.

He won't find one. A Claude Code `marketplace.json` has no field that restricts what else users can install. The control he wants is a marketplace allowlist, and in Claude Code that allowlist is a managed setting named `strictKnownMarketplaces`. Henrik's next step is therefore outside his catalog repository: whoever manages Claude Code settings for the firm's machines sets `strictKnownMarketplaces` in managed settings. No edit to the catalog file takes the place of that setting.